Lucía reads a diff that adds a claim status panel to an insurer's customer portal, and it looks clean. She doesn't have the implementation plan open, so she can't see that it required caching.

Claude's pull request review catches this, because its compliance pass reads the committed `plan.md`, the implementation plan. The check run lists each finding with a severity (Important or Nit), a file and line, and the issue. For this change, two of the rows read:

| Severity | File:Line | Issue |
|---|---|---|
| Important | portal/src/claims/StatusPanel.tsx:22 | Compliance: the panel fetches on every render. plan.md says it must cache, because claims-core allows 50 requests a second |
| Nit | claims-api/tests/test_status.py:8 | Bugs: no test covers a paid claim with no expected date |

`claims-core` is the older internal system behind the portal's backend. The first row exists only because the review compared the code with the plan.